**Who on my team should get an Enterprise Admin API key that can write to Claude Tag? My plan was one shared key for all the platform engineers.**

Give it to fewer people than that. In the Claude Tag API (beta, Claude Enterprise organizations only), the `write:claude_tag` scope isn't limited to what a key created. Any key with it can update or delete the credentials in a Bundle, the Claude Tag object that holds secrets Claude uses to reach outside services from Slack. That reach includes credentials an admin added by hand in claude.ai. The exception is read-only credentials, marked `read_only: true`, which the API can't update or delete.

Engineers who only need to list or audit credentials can work with `read:claude_tag`. Reserve `write:claude_tag` for the few people and systems that make changes.